"Agent toolset" is the name that Claude Managed Agents gives to its collection of built-in tools. The collection has eight members: bash, read, write, edit, glob, grep, web fetch and web search. The agent uses these tools in its sandbox, which is the environment where a session's tools and code run. They come with the service, unlike custom tools, which a developer defines and runs in their own code.